Dmitri studies tumor cells at the bench. He introduced himself to Claude with "I'm a biologist and my work focuses on cancer," asked for examples of AI changing scientific work, and found little in the results that touched his experiments.

His introduction gave too little context, the information Claude reads before it replies. The Claude Academy course AI Fluency for Scientists (beta) uses this exact sentence as its example of "not enough." The word "cancer" could mean screening, drug discovery or bench research. Claude can't tell which, so it may not surface the most helpful information.

Dmitri can repair the prompt by stating his research question, his model system and his method. Those three items let Claude judge what is relevant. He should stop short of listing every detail, since too much information can bias Claude and narrow the results.